**How to make a first List Plugins request**

These steps fetch Plugins from `GET /v1/organizations/plugins`, the Claude API endpoint that lists the Plugins of a Claude Enterprise organization. The Plugins API is not offered to Claude Platform (Claude Console) organizations or to organizations with HIPAA readiness enabled.

1. Choose a credential. Use an Admin API key that has either the `read:plugins` scope or the `read:org_audit` scope. A Compliance Access Key with `read:compliance_org_data` also works, provided that the Compliance API is enabled.

2. Put the key in `ANTHROPIC_API_KEY` and send the request:

```bash
curl https://api.anthropic.com/v1/organizations/plugins \
    -H 'anthropic-version: 2026-10-21' \
    -H "Authorization: Bearer $ANTHROPIC_API_KEY"
```

3. Keep the `anthropic-version` line. You may add `anthropic-beta: ce-plugins-2026-09-01`, which the endpoint accepts without requiring it. Any request that leaves out that beta header, as this one does, must send `anthropic-version`.

4. Set the page size if the default does not suit you. Without a `limit` query parameter, a page holds up to 20 Plugins. Values from `1` to `100` are allowed:

```bash
curl "https://api.anthropic.com/v1/organizations/plugins?limit=100" \
    -H 'anthropic-version: 2026-10-21' \
    -H "Authorization: Bearer $ANTHROPIC_API_KEY"
```

5. Read the two top-level fields of the response. `data` is the array of Plugins, and `next_page` is a string token or null.

6. If `next_page` is a string, send it as the `page` query parameter of the next request; `page` accepts at most 2048 characters. Repeat until `next_page` is null. A short page, or an empty one, can arrive while the token is still set, so the token alone tells you when the list has ended.